**I'd like my agent to run every morning without me triggering it. Does Claude Managed Agents have anything for recurring runs, or do I need my own cron box?**

The feature you want is called scheduled deployments. In Claude Managed Agents, which is in beta, a scheduled deployment runs your agent on a recurring cron schedule, and a daily morning job is that kind of recurring run.

Compare it with the basic flow. There, your application creates a session (a running agent instance within an environment), sends a user event and reads the streamed events until `session.status_idle` arrives. That suits work started by your code or your users. When the trigger is the clock, use a scheduled deployment.